**Claude Opus 5.6 system card**

The system card for Claude Opus 5.6 is the Anthropic document that records the model's safety evaluations and deployment decisions. It is hosted on anthropic.com at https://www.anthropic.com/document/claude-opus-5-6-sonnet-5-6-system-card. The system card is a separate resource from the announcement, which is the launch post for Claude Opus 5.6 on the same site.